After pausing for about a minute, a one-off check at a museum audio-guide company ends with exit status `3` and lists one exported Access Transparency event as not yet covered. The developer's script handles only `0` and `1`.

This is how `axt-verify events FILE` treats a pending event, one whose index is beyond the latest published checkpoint of the transparency log (beta). Unlike the scheduled `run` command, it has no later run to settle the matter, so it waits up to a minute for a covering checkpoint. When none arrives, it reports the event as not yet covered and exits with `3`. The script should run it again later.

Retries should not go on indefinitely. If the same event is not yet covered on two runs at least a day apart, the developer treats it as a verification failure and escalates as for exit status `1`, to the Anthropic account representative or Anthropic support.